**Q: As an admin, how do I give every Claude Code user our remote MCP servers without taking away the ones they've set up themselves?**

Deploy the `managedMcpServers` setting. It provides remote MCP servers to every user alongside the MCP servers that users add on their own, so people get the organization's servers in addition to theirs.

The key works only in managed settings, the Claude Code configuration that an organization deploys. It is out of scope for the user file `~/.claude/settings.json`, the project file `.claude/settings.json`, and the local file `.claude/settings.local.json`, so committing it to a repository is not a way to roll the servers out. Note also that the setting is for remote servers.